**Claude Ship page: adding a repository for PR Steward**

The Claude Ship page, at **Organization settings > Claude Ship** (claude.ai/admin-settings/claude-ship), is where PR Steward is turned on. PR Steward is the Claude feature that pushes fixes to GitHub pull requests. The page's **Repositories** table shows every listed repository with its **Steward** setting. To add an unlisted one, click **Add**, connect a GitHub account if asked, and select the repository. Adding it can start Code Review there, which is billed. To change that, set when reviews run or turn off Code Review for the repository.